In a Claude Enterprise MCP tunnel, `HTTPS_PROXY` carries the address of your corporate HTTP forward proxy. Two components of the tunnel stack read it, and both need it: the setup component and the tunnel client. With the environment variable set, each of them connects to Anthropic through the forward proxy. The value has to start with `http://`, despite the variable's name:

```
http://proxy.example.corp:3128
```